**Found this in our logs and I didn't write the integration. What is it telling me?**

```text
"thinking.type.disabled" is not supported for this model. Use "thinking.type.adaptive" and to minimize thinking, set "output_config.effort" to "low".
```

That's a 400 error from the Messages API, and it means a request sent `thinking: {"type": "disabled"}` to Claude Opus 5.6. Thinking can't be disabled on that model. The change affects code carried over from Claude Opus 5, 4.8, 4.7, 4.6, 4.5 or 4.1, or from Claude Sonnet 5.

Search the integration for the place that sets the thinking type. Change it to `"adaptive"`, or drop `thinking` (`Thinking` in C# and Go) entirely. If the setting was there to save tokens, use a lower effort level, as the message suggests with `"low"`.